# Preferences, settings and security posture in the Claude Compliance API: a comparison

Three of the Organizations endpoints in the Claude Compliance API are easy to confuse: user preferences, settings and security posture. All three are GET requests about one organization, but they answer different questions.

| Endpoint path | What it returns | Organization path parameter |
|---|---|---|
| `/v1/compliance/organizations/{org_uuid}/user_preferences` | A list of organization members' personal preferences | `{org_uuid}` |
| `/v1/compliance/organizations/{organization_id}/settings` | The organization's effective settings | `{organization_id}` |
| `/v1/compliance/organizations/{organization_id}/security_posture` | The organization's security controls and their current results | `{organization_id}` |

**Subject.** The `user_preferences` endpoint is about the members of an organization and their personal preferences. The `settings` and `security_posture` endpoints are about the organization itself.

**Content.** A call to `settings` retrieves the effective settings for the organization. A call to `security_posture` gets two things together, namely the security controls and the current results of those controls.

**Release status.** The `user_preferences` endpoint is in beta.

**Path parameter.** A path parameter is the placeholder in braces that a caller replaces with an identifier. The `settings` and `security_posture` paths call the organization's placeholder `{organization_id}`. The `user_preferences` path calls it `{org_uuid}`, the name that the users and roles endpoints of the same API also use.